# Pre-merge checklist for Go code that touches Managed Agents

Run through these items before approving a change that uses Claude Managed Agents (beta) through the Anthropic Go SDK. A session is a run of an agent, and an environment is the object that a session references by ID.

**1. Is every download body read and closed?** `client.Files.Download` does not return bytes. It returns a response whose `Body` carries the content. The expected sequence reads, closes, checks the read error and only then writes:

```go
data, err := io.ReadAll(resp.Body)
resp.Body.Close()
if err != nil {
    panic(err)
}
if err := os.WriteFile(filepath.Join(outDir, f.ID), data, 0o644); err != nil {
    panic(err)
}
fmt.Printf("%s %q\n", f.ID, f.Filename)
```

**2. Does any local path contain `f.Filename`?** It should not. That name came from the agent or from whoever uploaded the file. The path uses `f.ID` inside a per-session directory, and the filename appears only in the printed line:

```go
outDir := filepath.Join("session_files", session.ID)
if err := os.MkdirAll(outDir, 0o755); err != nil {
    panic(err)
}
```

**3. Are environments fetched with the right method?** One environment comes from `client.Beta.Environments.Get(ctx, environment.ID, anthropic.BetaEnvironmentGetParams{})`. A listing comes from `client.Beta.Environments.List(ctx, anthropic.BetaEnvironmentListParams{})`, which takes no environment ID.

**4. Does teardown code assume that deleting an environment always succeeds?** `client.Beta.Environments.Delete(ctx, environment.ID, anthropic.BetaEnvironmentDeleteParams{})` is allowed only when no sessions reference the environment. A change that calls it should handle the returned error and explain why no session still points at that environment.